**Q: Writing a skill for Claude for Financial Advisors that drafts something a client might read. What do the design rules require, and what happens if the connector is unavailable?**

Client-facing output routes through `/compliance`. Under the design rules of Anthropic's Claude for Financial Advisors plugin, a skill that produces something a client might see has to say so in the skill and point at that compliance check. A separate rule, "Degrade gracefully," covers the missing connector, meaning the link to a third-party system the skill reads from. When a connector is not available, the skill should fall back to paste or upload rather than failing.